Seed marketplaces in Claude Code, those registered from a plugins directory populated at build time, are read-only. Claude Code never writes to the seed and forces `autoUpdate` off for them. On a seed marketplace, `claude plugin marketplace update <name>` and `remove` without `--scope` fail, and the message names the seed directory. Where the repository's settings enable a seed plugin, a user opts out with `claude plugin disable`, not by removing the marketplace.